**"Not specified" and matching structure in a combined sublease summary**

When a sublease does not explicitly state something, the merged summary is supposed to say "Not specified". The same prompt keeps the merged result in the layout of the per-chunk summaries, with bullets under one XML header for each topic:

```
1. Parties involved (sublessor, sublessee, original lessor)
2. Property details (address, description, permitted use)
3. Term and rent (start date, end date, monthly rent, security deposit)
4. Responsibilities (utilities, maintenance, repairs)
5. Consent and notices (landlord's consent, notice requirements)
6. Special provisions (furniture, parking, subletting restrictions)
```

Both instructions belong to the final meta-summarization prompt in the Claude Cookbook's "Summarization with Claude" guide, dated August 7, 2024.